Turning off telemetry in Claude Code has a side effect for anyone who wants to measure `/code-review` on their repository's old bugs. With `DISABLE_TELEMETRY`, `CLAUDE_CODE_DISABLE_NONESSENTIAL_TRAFFIC`, or one of a few other settings in place, the command that builds that eval is switched off. The affected command is `/eval-builder`, which is in public beta and lists telemetry left on among its requirements.